**Q: Someone told me that a slash command can pull in one of my plugin's skills simply by mentioning its name in the prompt. Is that true?**

Yes. The command-development skill of the plugin-dev plugin (anthropics/claude-plugins-official) says a Claude Code slash command can use a plugin skill for specialized knowledge by mentioning the skill's name to trigger its invocation. The skill you name must exist in the `plugin/skills/` directory. The example command documents an API file passed as its first argument (`@$1`):

```markdown
Document API in @$1 following plugin standards.

Use the api-docs-standards skill to ensure:

- Complete endpoint documentation
- Consistent formatting
- Example quality
- Error documentation

Generate production-ready API docs.
```

Beyond the name, the command should document the skill's purpose and explain what the skill provides.